`BetaToolUseBlock` is the block that holds a tool call on the beta endpoint, `client.beta().messages()`, of the Anthropic Java SDK. It has an `.input(...)` method that takes a class and reads Claude's tool input as that type.

```java
betaToolUse.input(MyInput.class);
```

In this line `MyInput` stands for your own input class. The non-beta counterpart, `ToolUseBlock`, lacks the method entirely, and its input is reached with `._input().convert(...)`.